Checklists on the Readiness page of the Claude for Government tenant admin portal single out the first unfinished required step. That step shows why it is blocked, and it either offers a button leading to the page where the fix is made or names who it is waiting on, for example **Waiting on Anthropic**. Any other unfinished steps are grouped under **Also review**, each with its own reason, and a tenant administrator should check those as well if people can't use Claude.